**When a running job needs your input in the desktop app**

If a card with a question appears during a local Claude Code session in the desktop app while a claude.ai connector is working on a long server-side job, reply on that card. Where the session has no way to present the question, the app asks the server behind the connector to cancel the job instead. This is how the desktop app handles questions from a claude.ai connector's MCP task, a job that a Model Context Protocol (MCP) server runs itself.